**How can Anthropic distinguish my clients' traffic when every call comes from my organization?**

I run a writing tool built on the Claude API. Some clients are freelancers and some are agencies with dozens of staff. Is there a way to mark whose request is whose?

**Answer:** Claude Platform has user profiles for this. The people and businesses who reach Claude through your product are your "end customers", and their requests all arrive under your organization. A user profile lets Anthropic separate one end customer's requests from your own and from those of every other customer. Both kinds of client fit, since the customer behind a profile can be a single person or a company.